A monitoring script for a math homework helper marks a turn as "cached" whenever the Claude API reports that nothing diverged from the previous request. The script's author assumes that no reported difference means the prompt cache was read.

Those are separate questions. The comparison made by cache diagnostics is about request structure: whether the model, system prompt, tools, or message history diverged from the request named in `diagnostics.previous_message_id`. It is independent of whether the cache actually hit.

The `diagnostics` result is meant to be combined with `usage.cache_read_input_tokens`, which drops to zero on a miss. The script should log both values for each turn. The usage field shows whether the cache was read, and the `diagnostics` field shows whether and where the request diverged from the previous one.